Elena wants her refactoring agent to work through a module while she is at lunch. Approving each edit defeats the purpose, but she also wants a way back if the result is poor.

Two Claude Agent SDK options work together here. The permission mode `acceptEdits` approves the agent's file edits without a prompt. File checkpointing backs up files before the Write, Edit, or NotebookEdit tools change them, so she can rewind afterward. In Python:

```python
options = ClaudeAgentOptions(
    enable_file_checkpointing=True,
    permission_mode="acceptEdits",
    extra_args={"replay-user-messages": None},
)
```

The TypeScript equivalent of the mode is `permissionMode: "acceptEdits"`. The `replay-user-messages` argument delivers the UUIDs that serve as restore points. Elena should remember that a rewind doesn't undo a Bash command's changes unless a tool such as Write or Edit had modified that file in the main conversation.